**Q: How is Claude Ship priced? Flat fee?**

It is not a flat fee. Claude Ship usage is billed on tokens, so turning it on can add to an organization's costs. The total depends on how many pull requests are covered and how large they are, which review level is chosen, how often reviews run, and how much work PR Steward, the agent that handles fixes, ends up doing. To keep costs bounded, admins can set spend limits for Code Review and for PR Steward. Running the `/ship` command in Claude Code is treated differently: it counts as regular Claude Code usage.